A handbook SFM or a "typical" feed is, in the skill's own words, "a rate the model invented, with a unit", so a missing reamer or chamfer mill row is no licence to supply one. The closest row in the cutting data table stands in, is identified as a stand-in, and puts that element at rung 4, the lowest rung of the hours ladder. If the whole material lacks data, no cut time is computed and the run drops to rung 4 too, unless the estimator types values in (`estimator_entered`). Both rules belong to the feature path of Claude for Manufacturing's quote-build skill.